How far can large language models speed up and automate the building of exploits for flaws that are already disclosed but not yet fixed? Anthropic evaluated that question in an article it published on June 8, 2026. A vulnerability in this disclosed-but-unpatched state is called an N-day, which gives the article its title, "Measuring LLMs' impact on N-day exploits."